**If I log with summaries in staging and omit them in production, am I testing the same Claude behavior?**

Yes. The `display` option inside the Messages API `thinking` field decides only what text sits in the thinking blocks. What Claude generates, what you're billed and the signature don't depend on it. You aren't locked to one value either, since `display` may change from one request to the next.

```json
{"thinking": {"type": "adaptive", "display": "summarized"}}
```

Swap in `"omitted"` for production and the blocks come back empty. One thing to allow for in both environments: when Claude skips thinking, the response has no thinking block at all, and no `display` value brings one back.